**Using files from a USB stick or network share with Claude Science on Windows**

Data on a network share, a mapped network drive, or a FAT or exFAT drive (the format of many USB sticks and memory cards) has two routes into the Claude Science desktop app on Windows: attach the files in the chat, or copy them into a local folder. The app accepts a grant only for a folder on a local drive formatted as NTFS or ReFS, and an entire drive like `D:\` doesn't qualify either. Access to this closed standalone app stopped December 16, 2026, or January 8, 2027 for Enterprise.